Agent opportunity, internal transformation, AI commitment, white space against existing spend, and industry fit were the five dimensions used to score mid-market tech accounts in an Anthropic territory-prioritization project. Accounts in the industries group, such as financial services or retail, were scored on a separate five-dimension rubric. Sales leader Travis Bryant defined both rubrics with Claude as the first step of his account propensity scoring in Claude Cowork.